The Anthropic integration on Zapier was processing 10 times more tasks than the year before, according to Anthropic's Claude Enterprise case study on Zapier. The case study ties the growth to Zapier's users, who were building workflows that draw on Claude's capabilities for their own businesses, and presents it as Zapier's AI philosophy translating into more valuable tools for customers.